# Briefing: What a Spend Limit Reports About Itself

A configuration for the `anthropic_beta_spend_limit` resource in the Anthropic Terraform provider is short. The documented example, which uses a sample user ID, caps one member's metered spend at $500.00 per month in USD:

```terraform
resource "anthropic_beta_spend_limit" "example_beta_spend_limit" {
  amount = "50000"
  scope  = { user = { user_id = "user_01WxYzAbCdEfGhJkMnPqRsTu" } }
  period = "monthly"
}
```

Beyond these arguments, the resource exposes read-only attributes that identify the limit and date it.

**Tagged IDs.** The limit's own unique identifier is `id`, which has the form `spl_...`. A second identifier appears inside `auto_raise`, the block that describes an automatic raise on a Claude Enterprise member's per-user limit. There, `spend_limit_increase_request_id` has the form `slir_...` and names the spend-limit increase request whose automatic approval set the limit.

**Datetimes.** Three attributes use RFC 3339 format. The `created_at` value records when the limit was created, and `updated_at` records when it was last modified. The third, `expires_at` within `auto_raise`, marks when the raise expires, which is the start of the limit's next period. A past value in `expires_at` is possible, because the raised amount stays on the limit until Anthropic reverts it some time afterward.

**The revert.** To learn what the limit will look like after a raise, read `reverts_to` within `auto_raise`. It describes one of two results: the member's earlier per-user amount comes back, or the limit is removed and an inherited limit applies again.